Your project has ended, and the tunnel that carried traffic to its private MCP servers is no longer wanted. With the organization's admin role, you can close it from the Claude Console. Go to the MCP tunnels page and switch the sidebar workspace picker to the tunnel's workspace. Find the tunnel in the list and open its row menu. The entry to select there is **Archive**, which cannot be reversed. This applies to MCP tunnels on Claude Platform, in research preview with access granted on request.